**Need to kill Claude Tag's access to an AWS role now. Is Revoke active sessions enough?**

Not alone: if new sign-ins are still allowed, Claude signs in again and gets new credentials. To cut access before the 1-hour credentials expire, go in this order:

1. Stop new sign-ins. Either change the IAM role's trust policy so it doesn't accept Claude's tokens, or remove the connection. To remove it, click **Remove** in the role's row of the **Cloud roles** table on the **Federated agent access** page, then **Remove role**.
2. Wait about a minute for the change to take effect.
3. In IAM, use the role's **Revoke active sessions** option.

Revoking affects everyone who uses that role. Afterward, check CloudTrail for later sign-ins, and consider any other roles that this role can assume.